# Full Data Versus Thin Data in Churn Reports

Anthropic's Small Business plugin includes the review-reputation skill, whose `churn-signals.md` reference tells Claude how to report on customers who have gone quiet. Several of its rules change with how much the connected data contains.

| Question | When the data supports it | When the data falls short |
|---|---|---|
| What is the customer's normal interval? | The customer's own order history is used | With fewer than three orders, the business's median is used and the customer is labeled an estimate |
| How is past value measured? | Lifetime spend is the most useful measure | Order frequency is next, then most recent order size |
| Why were refunds requested? | The report states what the data shows | Unrecorded reasons are reported as unavailable, not inferred |

The value measure matters because the skill sorts quiet customers by what the relationship was worth, not by how long they have been silent. An owner can hold about fifteen conversations rather than two hundred, so those fifteen should be with the customers who mattered. Whichever measure the data actually supports, Claude is to say which one it used.

The same discipline applies to Shopify order analysis, where Claude is to report what the data shows and nothing beyond it. Four patterns are worth surfacing. When fulfillment time drifts up, the report gives both the current window's number and the prior window's. Repeat refunds against one product or one date range are flagged, as are rising partial or split shipments. First-order customers who never returned are given as a share of the window.